The release checklist for a ski resort's snow-report bot has one red line left. The bot, built on Claude, passes its tests for accuracy and tone but misses its target for response time. Out of habit, the developer opens the prompt file to begin a sixth rewrite.

A failed eval, meaning a test of output against a success criterion, does not always call for new wording. Anthropic's prompt engineering guide concentrates on criteria that prompting can control, and it says plainly that some criteria and some failing evals are better solved by other means. Its own example concerns latency and cost, which a different model can sometimes improve more easily.

Before editing, the developer should ask whether the prompt really governs the failing measure. For this speed target, trying another Claude model and rerunning the same test is a reasonable step to take ahead of another rewrite.